Two colleagues compare notes on how their programs should sign in to Zoom. One runs nightly jobs with no person logged in; the other sells a product to many customer companies whose individual users connect their own accounts.

The `zoom-general` skill of the partner-built Zoom plugin for Claude (anthropics/knowledge-work-plugins) indexes three OAuth pattern guides. "Backend Automation (S2S OAuth)", where S2S means server-to-server, runs server-side jobs with account-level OAuth credentials, which fits the nightly jobs. "Server-to-Server OAuth with Webhooks" combines account OAuth with event-driven backend processing, for when those jobs should react to events. "SaaS App OAuth Integration" implements user-level OAuth in multi-tenant SaaS apps, which fits the second colleague.

If either of them later hits an OAuth scope or token mismatch, the separate guide "Token and Scope Troubleshooting" (`use-cases/token-and-scope-troubleshooting.md`) is the one for debugging it.